**Does the Epilepsy Foundation's tech lead have a rule of thumb for using AI?**

He does. David-Alexandre Jost, Chief Technology and Innovations Officer of the Epilepsy Foundation, a nonprofit serving people with epilepsy across the United States, was asked in a Q&A with Anthropic which principle he keeps returning to across grants, analysis and everything the Foundation is rolling out. His reply was: "Ground it in what you can stand behind, and keep humans in the loop." The rule has two parts. AI work should rest on material the organization can vouch for, and people should stay involved in the process. One example of the first part is Sage, the Foundation's Claude-powered epilepsy assistant, which answers only from the Foundation's medically reviewed content.